**Briefing for admins: full-tool interactive connectors in Claude**

*What changed.* Anthropic's changelog entry "Interactive connectors can now open the whole tool in Claude" describes an update that lets people work with a connected tool inside Claude, beside the conversation or in full screen, where the connector supports it.

*Who gets it and when.* At the time of the announcement the update was rolling out on all plans, both on the web and in the Claude desktop app. It ships as part of the new Claude, the version that brings chat and Cowork together. An account that does not yet have the new Claude will not see it, so members may get it at different points.

*What users can do on their own.* Opening a connected tool no longer requires a prompt; a user can open it directly. Frequently used tools can be pinned to the sidebar and to the + menu.

*What stays the same.* Admin controls over connectors carry over unchanged, and an admin can restrict a connector's tools by the same means as before the update. On the user side, when Claude edits a page, row or file in an open tool, the user approves that action in the same way as any other connector action.